While reading a vendor's appendix, an IT buyer notices a list of other companies the vendor uses to handle customer data and asks whether that list is fixed once the deal is signed. These companies are subprocessors, and the saas-msa-review skill in Anthropic's claude-for-legal commercial-legal plugin has a check for them. It treats them as a data protection issue that is SaaS-specific, because the subprocessor list changes over the life of the subscription.

The check has three elements. The current list may be published, available on request, or unavailable. Change notification may come with an advance notice period, or there may be none. Objection rights may be blocking, notice-and-terminate, notice-only, or none. Claude is told to compare each finding with the team's position in `~/.claude/plugins/config/claude-for-legal/commercial-legal/CLAUDE.md`.